The Anthropic SDK for AWS Bedrock, the TypeScript and JavaScript library for accessing the Claude API via AWS Bedrock, supports Deno v1.28.0 or higher. On Deno the import uses an npm specifier, which is the package name with `npm:` placed in front of it. The `AnthropicBedrock` client class is therefore loaded like this:

```js
import { AnthropicBedrock } from "npm:@anthropic-ai/bedrock-sdk";
```